**Q: I assumed that one admin links Planning Center to Claude and then the whole staff can ask about all of our church's data. Is that how it works?**

No. With the Planning Center connection listed in the Claude marketplace, every user signs in with their own Planning Center account. The listing puts it this way: "Each user connects with their own account, so Claude only sees what their Planning Center permissions allow." Access therefore follows the individual. If two staff members hold different permissions in Planning Center, Claude's view of the ministry data for each of them is bounded by that person's own permissions. Anything that your Planning Center account isn't permitted to see is also outside what Claude sees when you connect.